**A newly listed design system isn't showing yet**

An admin adds `acme-events@acme-brands` to the organization's design systems, yet a colleague's **Settings > Design systems** page in Claude Desktop on third-party (3P) still shows the old entries. The first thing to ask is whether that colleague has restarted the app, since an edited list of design systems reaches each user at restart. This holds for a list edited in the Enterprise Admin Console and for one set with `artifactsDesignSystemPlugins`.